A Claude Science plugin, which bundles several skills with the connectors they use, is shared the same way as a skill: open its menu, select **Share**, and add teammates. The starting point is your plugins page at claude.ai/customize/plugins/yours, and a Team or Enterprise plan is required. Specialists added from the Claude Science desktop app come over as plugins and can be shared this way too.